**Back in my hand-rolled agent loop, calling a helper agent was like calling a function: the answer came back as the result. Same thing in Claude Managed Agents multiagent sessions?**

It works differently. When the coordinator (the agent that delegates) spawns a subagent, the spawn returns immediately, without the finished work. The subagent runs in its own thread, and its report reaches the coordinator in a later turn.

This suits parallel work: a coordinator can send one change to three reviewers and a test writer, whose threads run side by side in the same container, and then merge the reports once they arrive. You write no orchestration code for it. Your client still creates one session and reads one stream. The feature is in beta, and the SDK sets the `managed-agents-2026-04-01` header automatically.